Waiters at a restaurant group consult a tablet assistant whose tool definitions are permanent, whose specials list is replaced each morning, and whose chat changes with every question. The developer asks whether one request-wide setting can mark all three layers separately.

It cannot. Automatic prompt caching on the Claude API, set through the top-level `cache_control` field, places exactly one breakpoint. That breakpoint lasts 5 minutes by default, or 1 hour with `ttl: "1h"` on the field. Several stability boundaries, or a different TTL per block, need explicit `cache_control` markers:

```json
"system": [
  {"type": "text", "text": "<permanent instructions>", "cache_control": {"type": "ephemeral", "ttl": "1h"}},
  {"type": "text", "text": "<today's specials>", "cache_control": {"type": "ephemeral"}}
]
```

Tools render before `system`, so the first marker covers them too. The 1-hour entry comes ahead of the 5-minute one, as the ordering rule requires. Where automatic caching is available, the top-level field can still handle the chat.